**Which login events get copied to linked organizations in the Compliance API Activity Feed, and who gets them?**

Six types are copied from the parent organization's record, in two groups.

Sign-ins and sign-outs go to the linked organizations that the member belongs to: `sso_login_succeeded`, `magic_link_login_succeeded`, `social_login_succeeded`, and `user_logged_out`.

Failed sign-ins go to the organizations of the member who has that email address: `sso_login_failed` and `magic_link_login_failed`.

A copy is a separate activity entry whose `organization_id` is the receiving organization. You read copies by calling `GET /v1/compliance/activities` with a key restricted to that one organization. They are not backfilled, so nothing from before December 2026 has a copy.